An operations analyst uses a formula in grid cells to send survey comments to Claude. Most cells can run as they are, but one needs its own request settings and should use a colleague's credential. She had planned to build a separate file just for that cell.

The cell-based CLAUDE function can handle both needs in place. The evaluation output in the Claude Cookbook's retrieval augmented generation guide, dated July 2, 2024, records two ways to specify API parameters, the settings sent along with a request to Claude. First, parameters can be given as additional arguments after the prompt and the model. Second, an API key can be passed for a specific cell using `"api_key"`. The analyst therefore keeps the prompt and model at the start of the function, adds her settings after them, and supplies the colleague's key with `"api_key"` in that one cell.